**I'm assuming the TRES ledger link skill can also give me a link straight to Cost Basis or Trial Balances. Right?**

No, it can't. The `tres-ledger-link` skill in the TRES Finance plugin for Claude Code is scoped to a single view, the Transactions tab of the TRES Finance ledger. Five other tabs are named as out of scope: Accounting, Roll Forward, Pivot Tables, Cost Basis and Trial Balances. When a user asks for a link to any of them, the skill instructs Claude to stop and tell the user that it does not cover those tabs. Its purpose is limited to filtered links that open the Transactions tab.